**Our gateway team told me Claude Code has to go through our proxy to Claude Platform on AWS. Do I just put their URL in `ANTHROPIC_BASE_URL`?**

No. An LLM gateway (the proxy your organization runs between Claude Code and the model provider) that fronts Claude Platform on AWS needs four provider-specific variables in place of `ANTHROPIC_BASE_URL`. Use them only when the gateway team has named that provider, as yours did. In Bash or Zsh:

```bash
export ANTHROPIC_AWS_BASE_URL=https://llm-gateway.example.com/anthropic-aws
export ANTHROPIC_AWS_WORKSPACE_ID=wrkspc_01ABCDEFGHIJKLMN
export CLAUDE_CODE_SKIP_ANTHROPIC_AWS_AUTH=1
export CLAUDE_CODE_USE_ANTHROPIC_AWS=1
```

PowerShell takes the same four variables in this form:

```powershell
$env:CLAUDE_CODE_USE_ANTHROPIC_AWS = "1"
```

The URL and workspace ID shown are examples. The skip-auth variable stops Claude Code from signing requests with AWS credentials, since the gateway holds those. If the gateway also needs its own token, add `ANTHROPIC_AUTH_TOKEN`.